**Q: I ran the starter chatbot from Claude Academy's MCP lesson, asked "what do the documents say?" and got an answer. Is it already reading my files?**

Not through the document tools. In the starter project from "Building with the Claude API", those tools have not been built yet, so whatever came back cannot have come from them. The reply is the model answering on its own. The lesson has you ask that question on purpose, so that you practice telling a tool-backed reply from one that came straight from the model. Once the tools exist, the Model Context Protocol (MCP) server owns document operations, while the MCP client handles your side of the conversation.